**A pairing session on a stubborn break**

Two engineers maintain a coding agent on the Claude API with Claude Mythos 5.2. The model has preserved thinking, so rewriting history that was already sent invalidates the `thinking` blocks after the rewrite.

**Priya:** The diagnosis header blamed the system prompt, so I froze the prompt. Then I reran the probe, our script that replays test conversations and counts dropped blocks. The number hasn't moved.

**Tomás:** What was the diagnosis kind?

**Priya:** `multiple`.

**Tomás:** Then the header told you about the first failing block and nothing else. With several edits on one request, the API reports only the earliest. Did you run `prefix_diff.py` on the first-break pair, the two requests where the conversation first stopped matching?

**Priya:** I have the output from before my change:

```
system[0] changed at char 78
messages[0] (user) content[0] (text) changed
messages[2] (user) content[1] (text) removed
```

**Tomás:** Those are attribution lines. Each is one edit with one site in our code. This is normal for a harness that grew the way ours did, and it means we should plan by line, not by pattern. What does it print now?

**Priya:** The `system[0]` line is gone. The other two are still there.

**Tomás:** So your fix worked. The drop count can't change while any edit is left on that pair, which is why the probe looks the same. Reverting on that result would throw away a correct change.

**Priya:** When do I trust the probe again?

**Tomás:** After all three lines have cleared. Write a separate diff for each remaining line, check each against the pair diff, and then run the probe end to end.